**If a Claude Platform MCP tunnel is "outbound-only", how can Anthropic send requests in? That sounds contradictory to me.**

The phrase describes the connection and says nothing of the requests carried over it. Two directions are involved in an MCP tunnel, and they point opposite ways.

The connection starts on your side: cloudflared, the connector in your network, dials out to the tunnel edge on Cloudflare's network. Your firewall sees only egress on port 7844, and no inbound port is opened.

Requests run the other way. Once the connection is established it stays open, and MCP requests travel over it from Anthropic toward your network, ending at your MCP server. MCP tunnels on Claude Platform are in research preview.